A brewery's batch-record tool has an integration test asserting that its agent's shell commands always get the same treatment. The test is flaky: a directory listing goes through, a later command waits for approval, and another is refused, although the configuration never changed.

The agent uses the `auto` permission policy of Claude Managed Agents, which makes its decision per call rather than per tool. The server considers the tool, the input of that particular call and the session's content up to that moment, so two `bash` calls can end differently. The test can read the outcome from `evaluated_permission` (`"allow"`, `"ask"` or `"deny"`) on each `agent.tool_use` event instead of assuming one verdict.

If the brewery wants every shell command treated alike, a fixed policy does that. This `configs` entry in `agent_toolset_20260401` pauses each one for approval:

```json
{ "name": "bash", "permission_policy": { "type": "always_ask" } }
```